**`run_batch`: executing Claude's batch tool calls**

`run_batch` is the Python function that the Claude Academy course "Claude with Google Cloud's Vertex AI" uses to handle a call to `batch_tool`, a developer-defined tool that accepts a list of other tool calls. It loops over `invocations`, reads each `name` and `arguments`, and passes them to `run_tool`, the application's tool routing function. It returns a list of entries with the keys `tool_name` and `output`.

```python
def run_batch(invocations=[]):
    batch_output = []

    for invocation in invocations:
        name = invocation["name"]
        args = invocation["arguments"]

        tool_output = run_tool(name, args)

        batch_output.append({
            "tool_name": name,
            "output": tool_output
        })

    return batch_output
```